**Q: I'm building a Zoom Contact Center integration with Claude and I keep guessing at permission names. Does the Zoom plugin have a list of them somewhere?**

Yes. The Zoom plugin, found at `partner-built/zoom-plugin` in the anthropics/knowledge-work-plugins GitHub repository, has an OAuth skill with a reference file at `skills/oauth/references/classic-scopes.md`. The permission names you want are OAuth scopes, and this file lists Zoom's classic ones. Each entry gives the scope name, a short description and the APIs associated with that scope.

The Zoom Contact Center scopes start with `contact_center_`. For example, `contact_center_region:read:admin` is described as "View all contact center region information". The file credits its content to Zoom's developer documentation at https://developers.zoom.us/docs/integrations/oauth-scopes/.